# How to log subagent activity in the TypeScript Claude Agent SDK

A subagent is a separate agent instance that the main agent spawns for a focused subtask. Claude starts one by calling the Agent tool, so delegation shows up as a `tool_use` block in the messages that `query()` streams.

**1. Find the invocation.** In TypeScript the content blocks sit under `message.message.content`. Accept two tool names, because current SDK versions emit `"Agent"` and older ones emitted `"Task"`.

**2. Read which subagent was chosen.** The tool input carries it in `subagent_type`.

**3. Mark messages from inside the subagent.** They have `parent_tool_use_id` set.

```typescript
import { query } from "@anthropic-ai/claude-agent-sdk";

for await (const message of query({
  prompt: "Use the code-reviewer agent to review this codebase",
  options: {
    allowedTools: ["Read", "Glob", "Grep", "Agent"],
    agents: {
      "code-reviewer": {
        description: "Expert code reviewer.",
        prompt: "Analyze code quality and suggest improvements.",
        tools: ["Read", "Glob", "Grep"]
      }
    }
  }
})) {
  const msg = message as any;
  for (const block of msg.message?.content ?? []) {
    if (block.type === "tool_use" && (block.name === "Task" || block.name === "Agent")) {
      console.log(`Subagent invoked: ${block.input.subagent_type}`);
    }
  }
  if (msg.parent_tool_use_id) {
    console.log("  (running inside subagent)");
    if (msg.agent_id) console.log(`  agent_id: ${msg.agent_id}`);
  }
  if ("result" in message) console.log(message.result);
}
```

When the delegation in this prompt happens, the first log line reads `Subagent invoked: code-reviewer`. The `?? []` fallback lets the inner loop skip any streamed message without content blocks.

The `agent_id` field appears on the assistant and user messages that a subagent produces, and it needs TypeScript Agent SDK v0.3.292 or later. Its value equals the `task_id` on that subagent's `task_started` event and its other task events, so log lines and task events can be joined on it.